**Whiteboard to feature list: a multiagent code-migration project**

A team has sketched a system in which several agents port a codebase together. Before building, it maps each box on the whiteboard to what Claude Managed Agents offers on Claude Models on Google Cloud (Anthropic managed), the Anthropic-run Claude API that is reached through a Google Cloud project. Sessions are available there, and the remaining listed Managed Agents features are labeled beta.

| Box on the whiteboard | Feature | Status |
|---|---|---|
| Several agents on one job | Multiagent orchestration, with dynamic workflows and session threads | Beta |
| Agent setup | Agent configurations | Beta |
| Repository | GitHub access | Beta |
| Execution environment | Cloud sandboxes or self-hosted sandboxes | Beta |
| Memory | Memory stores | Beta |
| Controls | Permission policies, session budgets, vaults | Beta |
| Everything else on the shortlist | Outcomes, event deltas, async tools | Beta |

One pair of rows needs attention together. The sketch combines self-hosted sandboxes with memory stores, and the offering's "Features not supported" list has entries on memory stores and on workers that matter to anyone planning to self-host. The team reads those entries before it settles on a sandbox type.

Two boxes, "input files" and "MCP servers", match nothing in the table because they are Messages API features. The Files API and the MCP connector both work with Claude Managed Agents as well. The connector is in beta, and so are its client-side MCP helpers. The team can't extend this to every Messages API feature, because only some of them carry over to Managed Agents. For each further feature, the details appear under **Availability** on that feature's page.